A Ruby developer who wants to call Claude Models on Google Cloud (Google managed) through the Anthropic SDK runs two `bundle add` commands. A Rust developer likewise runs two `cargo add` commands, whereas a PHP developer gets both packages, `anthropic-ai/sdk` and `google/auth`, from a single Composer line.

```bash
bundle add anthropic                                # Ruby
bundle add googleauth                               # Ruby
cargo add anthropic --features vertex               # Rust
cargo add tokio --features macros,rt-multi-thread   # Rust
composer require anthropic-ai/sdk google/auth       # PHP
```